**Rejecting a client document at Armanino: before and after Claude**

During an audit, the accounting firm Armanino asks clients for documents, and some of the documents that clients send are incorrect. Each such item is rejected, and the client has to be told why. Anthropic's case study on Armanino, in which the only models named are the Claude 3 model family, describes this step with and without the firm's Claude-powered document request tool.

| | Manual process | Claude-powered request tool |
|---|---|---|
| Who writes the message | An auditor, by hand | Claude, automatically |
| What the client receives | A rejection email | A formal note explaining why the document is incorrect, with detailed guidance |
| Effort going in | 10-15 minutes per rejected item, often with senior auditor review | "A small prompt," in Product Manager Maliq Lawrence's words |

Volume made the manual version costly. A typical audit had 50-75 rejected items, and the firm performs thousands of audits each year.

AJ Yawn, Armanino's Partner in Charge for Product and Innovation, set the standard for the replacement: "We needed this Claude-powered experience to act like a seasoned auditor." Lawrence described what comes back from the prompt as a personalized text of about three to four sentences that delivers exactly what the firm needs from the client in order to fulfill the request.

For this first Claude-powered use case, also called the document request explainer, the case study lists four expected benefits. Time spent writing rejection notes drops by 65%, the need for follow-up clarifications falls by 60%, thousands of hours are saved across the firm annually, and 90% of users report feeling more confident when using the AI-assisted feature.